Budget tracking in the `/claude-api hillclimb` loop, which improves a Claude-powered app round by round against a fixed eval, adds two amounts. One is `sum(cost_usd)` taken across every `vN/results.jsonl`, the per-case results file of round N. The other is the billed `usage` recorded on failed attempts in each variant's `errors.jsonl` sidecar. Failed spend is still spend, so the second amount belongs in the total. The cumulative figure is always derived from these files and is never stored in a maintained counter.